The weather-alert agent at a sailing-club app fetches forecasts with `curl`, and the developer currently pastes the forecast provider's key into a file inside each sandbox. She wants the commands to keep working without the key sitting where the agent can read it.

Self-hosted Claude Managed Agents handles this with an environment variable credential. The sandbox holds only a placeholder for the secret. The egress gateway, a proxy between the sandboxes and the internet, puts the real value into requests bound for the hosts that the credential lists.

Her server accepts these credentials only while the gateway is on, and it is off by default. She turns it on first, adds the provider's host to `egress.allowed_hostnames`, and then creates the credential with `networking` of type `limited`, that host in `allowed_hosts`, and `injection_location` set to `{"header": true}`.